`/analyze-bond-rv` is a command in the LSEG Financial Analytics Plugin, a partner-built plugin kept in the anthropics/financial-services GitHub repository. It performs relative value analysis on one or more bonds, which ends in an assessment of whether each bond is rich or cheap. The command draws on four kinds of input to get there: pricing analytics, yield curve context, credit spread decomposition and rate shock scenarios. Its definition lives in the file `plugins/partner-built/lseg/commands/analyze-bond-rv.md`.